**Practice post-incident review: a rollback brings back a leaked key**

This fictional case concerns the agent identity signing key of a self-hosted Claude Managed Agents deployment. The key signs tokens that name agents, and receivers (MCP servers and gateways) check them against a published key set.

**Monday.** The key leaked. The team at once published a key set containing only a new key, cleared the web host's cache, and restarted every server with the new key. They left the leaked key out of `published_key_files` and saw each server log the new key's ID as `signing_key_id`. A receiver keeps accepting a leaked key until it has the new set, so each owner was asked to fetch or paste the set immediately. Owners confirmed that all their instances had dropped the leaked key, and then revoked every session or credential issued for the team's tokens.

**Thursday.** An engineer rolled back an upgrade. The old release started from its old Compose directory, which still held the leaked key and an outdated `published_key_files` list.

**Finding 1.** A rolled-back release runs from its old values files or Compose directory. When those hold or name an earlier key, replace it with the key in use and its files before rolling back. Also bring `published_key_files` in line with the settings in use, since a stale list can put a leaked key back in the key set.

**Finding 2.** Monday's contact list left out an authorization server. The deployment uses workload authorization grants, and under those grants each authorization server is a receiver in a leak or a planned key change. The client registration for each `client_id` setting is one too. Each published key set has to go to every authorization server's administrator.